# Is the Claude Academy course "Model Context Protocol: Advanced topics" right for you?

The Model Context Protocol (MCP) enables language models like Claude to interact with external tools and data sources. It does this through standardized protocols, transports, and message formats. Claude Academy teaches the more demanding parts of MCP in a course called "Model Context Protocol: Advanced topics". The questions below help you judge whether to take it.

**Are you building MCP servers for production?** The course is written for engineers who build production MCP servers and need to understand the advanced capabilities of the protocol.

**Do you have the background?** Two things are expected before you start: a basic understanding of MCP servers and clients, and familiarity with async programming patterns. Someone who has not yet learned what an MCP server or an MCP client does should cover those basics first, because this course goes beyond them.

**Do the topics match your gaps?** The headline subjects are sampling, notifications, and roots. Sampling is how a server requests language model calls through its connected client, notifications are a message type distinct from request-result pairs, and roots grant a server access to specific directories. Each protocol flow is presented with an interactive walkthrough.

**Can you spare the time?** The course has 11 lessons and 1 quiz, and it takes about 1.5 hours. It awards a completion badge.

An engineer who understands basic MCP servers, is comfortable with async code, and now has to prepare a server for production fits the intended audience on every count.